**Will users have to pick an organization when approving my app?**

*I'm writing a QA script for Sign in with Claude and assumed there's an org selector to click through.*

Not with the scopes `openid`, `email`, and `profile`. For those, the approval page, where the user approves your app at `auth.claude.com`, doesn't ask for an organization.

If your app requests `openid email`, meaning the user's identity and email address, your script should expect two listed items: **Confirm your identity** and **Share your email address**. Adding `profile` gets you the user's name too, still with no organization question. Sign in with Claude is a Beta Service whose behavior can change during the beta, so recheck the script's expectations over time.